**Q: I'm fairly new to feature flags. A teammate told me the Unleash plugin for Claude Code can help decide whether a change even needs a flag, and doesn't only create them. Were they right?**

Your teammate was right. In the Unleash Feature Flags plugin for Claude Code, the `featureops` skill manages feature flags with Unleash, and evaluating whether a code change needs a flag is one of its five listed jobs. The other four follow a flag through the rest of its life. The skill creates flags with consistent naming, wraps code behind flags, plans progressive rollouts, and cleans up stale flags. Migration from GitLab belongs to a separate skill in the same plugin, `migrate-gitlab-flags`.